Priya is drafting a prompt that has Claude, called through Google Cloud's Vertex AI, sort customer bug reports by root cause. A colleague suggests letting the model reason at length from day one, just to be safe. She is unsure whether that is needed.

The feature in question is extended thinking, which gives Claude time to reason before it responds, and prompt evaluations should drive the decision to enable it. The recommended order is as follows:

1. Write and test the prompt without extended thinking first.
2. Run evaluations to measure accuracy.
3. If results fall short, work on optimizing the prompt.
4. Consider enabling extended thinking only if results still miss the standard after those efforts.

Priya therefore starts with the feature off and measures. Thinking tokens are charged and add latency, so her evaluation scores tell her whether those costs are worth paying.